Pulling the words out of a restaurant's PDF menu was easy for a front-end developer, but she also needs to know where each dish name and price sits on the page so that she can pair them up. With pdfjs-dist, the package for Mozilla's PDF.js library, that information comes with the text.

As the pdf skill's REFERENCE.md in Anthropic's anthropics/skills repository shows, each item returned by `page.getTextContent()` carries a transform array. The x position is `item.transform[4]` and the y position is `item.transform[5]`. The item's size is in `item.width` and `item.height`, and its text is in `item.str`. REFERENCE.md collects these values for advanced processing:

```javascript
const page = await pdf.getPage(i);
const textContent = await page.getTextContent();

const textWithCoords = textContent.items.map(item => ({
    text: item.str,
    x: item.transform[4],
    y: item.transform[5],
    width: item.width,
    height: item.height
}));
```

Here `pdf` is a document already loaded through `pdfjsLib.getDocument`, and `i` is the page number.